**The most useful line in `CLAUDE.md`**

If you want Claude Code to verify its own changes, tell it how to run whatever verification your repo already contains. That might be tests, a linter, a build that returns an exit code, a fixture-diffing script, or a browser screenshot compared with a mockup; the form hardly matters so long as the outcome is readable to Claude. The command for that check is worth more than any other line in `CLAUDE.md`. For example:

```markdown
# Commands
- Run one test file: pnpm vitest run path/to/file.test.ts
- Typecheck: pnpm tsc --noEmit
```